**Q: Our GitHub org restricts access by IP address. Could that be why Claude Approvals stays completely silent on our pull requests?**

Yes, it could. GitHub refuses requests from Claude Approvals, the check that reports who still has to approve a pull request, when they come from an address missing from the organization's IP allow list. The result can be no check and no comment.

The fix belongs to an owner of the repository's GitHub organization or enterprise. If you aren't sure the restriction exists, ask that owner to confirm it. Where it does, the owner needs to allow all of Anthropic's outbound addresses, not just some of them. Push a commit to your pull request once the addresses are allowed.